**How much room is left for another host on an MCP tunnel?**

Add up the Helm pods and Docker Compose hosts that already serve the Claude Enterprise MCP tunnel, then subtract the result from three. With two Docker Compose hosts running, one more host or one more pod fits. With three pods running, nothing fits until a count is lowered. The arithmetic works because each pod or host runs one tunnel client, and the tunnel limits allow no more than three tunnel clients across all installs together.